The default workspace of your Claude Console organization is where a Sign in with Claude app (beta) has to be submitted from, because the Console can't send a review from any other workspace. A second precondition applies to a confidential client, the type chosen for an app with a back end: its client authentication must be configured first, with a client secret or a signed JWT. If the default workspace is in the EU, the Console can't send the review at all, and you contact Anthropic support.